**Q: We run dbt and Airflow. I assumed the Data Engineering plugin would wire them together in one fixed way. True?**

Not quite. The Data Engineering plugin on the Claude plugin marketplace integrates dbt projects into Apache Airflow using Astronomer Cosmos, and it supports multiple execution modes and multiple parsing strategies, so the setup is not limited to a single configuration. dbt integration is also one of the areas covered by the plugin's 30-plus skills. To begin, you can use the prompt from its listing: "Set up a dbt project with Cosmos in my Airflow environment".